Sometimes a Workspace can't take the human review value that a request asks for. In that case the Claude API's beta Create Workspace call makes no change at all, and the text in the error's `message` tells the caller which alternative to follow. The setting involved is `human_review` within `inference_data_privacy`, a field gated by the `efs-2026-10-01` beta header value. This outcome is identified by status 400 and the code `human_review_not_available` in `error.details.error_code`.